**We've wrapped up a bunch of cases. I figure I should delete their folders from `matters/` to keep the Litigation Counsel Plugin tidy, right?**

No, leave them in place. The `matters/_README.md` of the Litigation Counsel Plugin (`litigation-legal` in anthropics/claude-for-legal) says that closed matters stay in the `matters/` folder and should not be deleted. Its stated reason is that closed matters are "the training set for portfolio judgment." Keeping them doesn't clutter the active view, because the `/portfolio-status` command filters closed matters out of active rollups by default. The ledger, `_log.yaml`, likewise covers all matters, including closed ones.